**Scheduled tasks in the cloud under the unified HIPAA configuration**

Scheduled tasks that run in the cloud are turned on by an Owner at Organization settings > Capabilities > Remote sessions, once a Claude Enterprise organization has applied the unified HIPAA configuration. Some organizations see the label Routines there instead of Scheduled tasks. Order matters: unified Claude, the experience that combines chat and Claude Cowork, must be on first, or cloud tasks created in chat or Cowork fail. Applying the configuration doesn't switch scheduled tasks on, and an Owner should wait one hour after it is applied before turning on any cloud feature.